Priya's desktop app ships with its own pinned copy of Claude Code, version 2.1.320, and passes in several stdio and HTTP tool servers. She is about to update the Claude Agent SDK for TypeScript and wants to know whether anything will break.

One breaking change applies to her. Version 0.3.333 switched the default of the `mcpServersDelivery` option to `'initialize'`. With that value, the SDK sends the MCP servers listed in `mcpServers` in the initialize request instead of on Claude Code's command line.

Apps that start their own Claude Code older than 2.1.326 with stdio, HTTP or SSE `mcpServers` must do one of two things. Priya can update Claude Code to 2.1.326 or newer, or she can keep the pinned copy and set this option:

```ts
mcpServersDelivery: 'argv'
```